`always_allow` is the default permission policy in two places on Claude Managed Agents (beta). For the agent toolset, the built-in tools such as `bash`, `write` and `edit`, it runs every call without approval. For custom tools, which your application executes, it passes every call along with no check. Since your application is the one that runs custom tools, it should look at the outcome of each call and execute only those that were allowed.